Frequent re-authentication and refresh tokens handed to clients with no secure way to keep them are two risks that arise when Model Context Protocol (MCP) implementations handle refresh tokens inconsistently. The first degrades the user experience, and the second is a security issue. Both were cited as possible consequences of having no common guidance in SEP-2207, "OIDC-Flavored Refresh Token Guidance," an MCP proposal from 2026-02-04. Protocol changes made after it became Final are found in the specification's changelog rather than in the proposal itself.